**Which tools does the CoCounsel Legal connector give Claude?**

The Thomson Reuters CoCounsel Legal connector provides five tools, according to its listing in the Claude marketplace. Their exact names are:

- `start_cocounsel_chat`
- `ask_cocounsel`
- `upload_file`
- `list_cocounsel_files`
- `get_cocounsel_output`

Four of the names contain "cocounsel," and `upload_file` is the one that does not. Using the connector and its tools requires a CoCounsel Legal license, a switch to the next generation of CoCounsel, and a Thomson Reuters Account. The connector is offered as a pilot and may be modified, suspended, or withdrawn at any time, in whole or in part, without notice.